Leaving one client tool call unanswered, or putting a sentence ahead of the results, makes the Claude Messages API reject the reply to a mixed `tool_use` response (client calls plus a server tool that hasn't run). Either slip returns a 400 `invalid_request_error` whose message includes `` `tool_use` ids were found without `tool_result` blocks immediately after ``. This user message fails because text comes first:

```json
{
  "role": "user",
  "content": [
    { "type": "text", "text": "Here's the result" },
    {
      "type": "tool_result",
      "tool_use_id": "toolu_01PjgRJLbXrXEMZwDNYLnBqk",
      "content": "Linux demo-host 6.8.0-52-generic x86_64 GNU/Linux"
    }
  ]
}
```